A genealogy helper needs only a few words from `claude-opus-5-6` to request an archive search, but the family summary that follows needs more room. The developer worries that raising the output limit mid-run means rebuilding the conversation by hand. In the Python SDK it doesn't. The tool runner, a beta helper that executes tools and tracks the conversation, offers `set_messages_params()` for changing request parameters such as `max_tokens`:

```python
for message in runner:
    runner.set_messages_params(lambda params: {**params, "max_tokens": 2048})
```

The lambda receives the current parameters and returns the updated set. This call doesn't take over message history, so the runner still appends the assistant message and tool result automatically. The TypeScript SDK behaves differently: calling `setMessagesParams()` inside the loop there drops the current iteration's assistant message and tool result.